**What `scope` and `resource` oblige the authorization server to verify**

`scope` states what an agent requests and `resource` names the MCP server it wants to use; they are the parameters sent with a workload authorization grant from a self-hosted Claude Managed Agents deployment. For every request, the authorization server confirms that the agent can use that MCP server and can have the requested scope. When `scope` is absent, the check still applies, this time to the server's default scope.